The §11 Securities Act template, one of the element templates for the claim-chart skill in Anthropic's claude-for-legal repository, lists three baseline elements. The plaintiff acquired a security issued pursuant to a registration statement; that registration statement contained a material misrepresentation or omission; and there is tracing, meaning the plaintiff's shares are traceable to the allegedly defective registration statement. A caveat notes strict liability on the issuer, due diligence defenses for underwriters and directors, and statutorily defined damages. Like every template in the file, it is a baseline to confirm against the controlling law.